**Comparing the same case before and after two changes**

To learn exactly which behavior shifted in a Claude-powered app during eval hill-climbing (`/claude-api hillclimb`), the analyzer, which studies transcripts between rounds, compares matching files:

```
baseline/traces/case_17_rep0.json
v2/traces/case_17_rep0.json
```

The comparison works because every repetition of every case is saved verbatim and separately per round. Each turn has `content`, optional `thinking` and `name`, and a `role` from `system | user | assistant | tool_call | tool_result`. The naming pattern is `traces/<id>_rep<k>.json`.